A small pilot team at a wildlife agency had been using Claude Desktop happily. Their technician, Omar, had typed the Claude for Government address into each machine's in-app configuration window by hand. Later he pushed a device profile holding just one telemetry setting, and the next morning every pilot user saw only the claude.ai sign-in screen.

The new profile is the cause. A Claude Desktop managed profile that sets a key such as `desktopHome` or an `otlp*` telemetry key, but has no `bootstrapUrl`, produces this screen, even on a device that was set up in the configuration window. `bootstrapUrl` is the key that tells the app where to reach Claude for Government.

Omar has two fixes: add `bootstrapUrl` to the profile, or remove the profile, which returns the device to local control. Either way, each user then fully quits Claude Desktop and reopens it.